An online shop's support bot can look up an order through a tool and also returns a JSON summary for the ticket system. The developer's code always parses the first piece of the response as the summary, and it fails whenever Claude decides to look up the order first.

The bot combines both structured outputs features of the Claude API: JSON outputs (`output_config.format`), which set the response format, and strict tool use (`strict: true`), which validates tool names and inputs against a schema. They can be used independently or together in the same request.

With both active, Claude has two options. It might call the tool first, which appears as a `tool_use` block, or respond with the JSON, which appears as a `text` block. The fix is to check each content block's type: handle a `tool_use` block as an order lookup, and parse a `text` block as the summary.